A create request built on a `compaction` block cannot carry a running async tool call into a new Claude API message thread. This applies to threshold compaction (beta, `compact_20260112` edit). The new thread has no record of running calls, so it won't accept the call's later results, and copying the call's turns in after the block doesn't change that. Keeping the messages before a block that has a summary fails differently: the API serves the request, doesn't store it as a thread, and gives no notice in the response. Every continue request that follows returns 404.